A front-end developer at an engineering firm is building an internal form for labeling Claude projects. For each label he must choose between a fixed dropdown and a free-text box, and so far he has hard-coded that choice from memory.

The Claude Admin API reports it. List Project Tag Keys (`GET /v1/organizations/apps/project_tag_keys`) returns `BetaProjectTagKey` objects, and each has the boolean `allow_any_value`, which says whether a project can be given a value that is not on the key's list.

When it is `false`, a project can be given only the key's active listed values, so a dropdown fits. When it is `true`, a project can be given any valid value except the key's archived listed values, so a text box fits, although those archived values remain unavailable. The Admin API for project tags is in beta for eligible Claude Enterprise organizations.